Before a steering committee meeting, a program manager at an insurance firm has to propose a scorecard for judging the company's rollout of AI coding agents. She wants a short list of categories that other teams already use.

Anthropic's guide "Scaling agentic coding across your organization" supplies one. It lists six ways in which teams measure the impact of agentic coding:

1. Sprint throughput
2. Time-to-completion
3. Migration acceleration
4. Developer satisfaction surveys
5. Onboarding speed
6. Cross-team collaboration

The guide presents these as the quantitative and qualitative approaches that teams are finding beyond simply counting lines of code, a metric that it describes as notoriously spotty. The program manager can use the six items as the rows of her scorecard and decide with each team which of them apply to its work.